**Turning off body substitution on a credential that's in use**

*We made a Claude Managed Agents environment-variable credential with both locations on and want to tighten it. Must I resend `header: true`, and what about sessions already going?*

You don't need to resend it. Updates to `injection_location`, the setting for which request parts receive the secret, merge one field at a time:

```json
{"injection_location": {"body": false}}
```

Body substitution goes off and `header` keeps its current value. A running session applies the change on its next operation, and from then on a placeholder in a request body goes out as the literal string. If `header` were already `false`, this update would disable both locations and return 400.